Six months from now, the meeting-notes summarizer that a furniture maker's IT team is building must pass an internal launch review, and the review form asks two things about each dependency: how mature is it, and which contract governs it? The team wants Anthropic's safeguards program on the workspace it uses through Google Cloud.

The program is Enterprise Frontier Safeguards (EFS), which can be turned on for a workspace on Claude Models on Google Cloud (Anthropic managed). For maturity, the answer is beta. For the contract, EFS is available under the company's agreement with Anthropic, with these as examples of the terms involved:

- the Internal use only terms
- the Commercial Terms of Service (anthropic.com/legal/commercial-terms)
- the Service Specific Terms (anthropic.com/legal/service-specific-terms)

The developer lists EFS as a beta dependency and passes those links to the reviewers.